Every Sunday evening, a veterinary clinic manager opens her calendar in one window and her inbox in another, then tries to work out in her head which meetings need preparation and which emails are urgent. She sometimes misses that an unanswered thread is tied to a meeting two days away.

The Claude app can do this synthesis once her calendar and mail are connected to it. Claude reads the calendar and inbox simultaneously, so it can spot connections that are easy to overlook while switching between tools. It then creates a structured overview showing what needs attention and when she has time to handle it. For Outlook, she uses the Microsoft 365 connector, which gives Claude access to her calendar and email. She then tells Claude the dates to analyze, where to search and the document format she wants.